**What happens to the rest of a turn when a desktop call fails?**

At a veterinary clinic, an agent checks a vaccine distributor's website and updates the clinic's desktop scheduling software. During testing, a click in the scheduling software fails in a turn that also contains several web lookups. The developer expects the whole turn to be lost, yet the lookups still run.

This is how the SDK tool runner behaves when the browser toolset and computer toolset (beta, Python and TypeScript SDKs) share one request. The tool runner is the helper that runs the agentic loop, and it knows each call's toolset from `toolset_name`, which is `browser` or `computer`. After a failed call, it skips only the later calls in that turn that belong to the same toolset. The failed click therefore cancels the turn's remaining computer calls and leaves its browser calls alone.